**Workspace member removals: what's the activity type, and which ID is which?**

The type is `platform_workspace_member_removed`, in the Claude Compliance API's activity feed at `GET /v1/compliance/activities`. It is written when a member is removed from a workspace. `user_id` holds the tagged ID of the member who was removed, and `workspace_id` names the workspace they were removed from. The party that performed the removal appears separately, in `actor`, so don't read `user_id` as the person who acted. To pull only removals, set `activity_types[]` to `platform_workspace_member_removed`, and keep paging until `has_more` is `false`, since a page can hold fewer than `limit` activities.